Priya runs engineering for an online tutoring company, and four of her developers have each proposed a different way to react to what happens in Zoom lessons. She wants one yardstick to judge them against.

The guide "Retrieve Meeting Details and Subscribe to Events", part of the partner-built Zoom plugin for Claude in the GitHub repository anthropics/knowledge-work-plugins, offers that yardstick. It compares five integration patterns: Webhooks, WebSockets, Meeting SDK, RTMS (real-time media for bots) and the Reports API. Each is rated on four things: latency, scope (account-level or meeting-specific), setup complexity, and what it is best for.

Priya can put every proposal through the same four questions. By the guide's ratings, for instance, only the Meeting SDK and RTMS are meeting-specific, RTMS is the only pattern with high setup complexity, and the Reports API has no latency rating because its data is historical.